An application built on Managed Agents has no way to send its work through Claude's batch processing, which is the asynchronous submission of many requests at 50 percent of standard API prices. That option is unavailable for Managed Agents, whichever model is involved. Bulk jobs such as summarizing thousands of articles qualify for batching when each item is expressed as a Messages API request. The feature that accepts those requests, with all models, is the Message Batches API.